**RAINN is a crisis-support organization, so I'm curious why its CTO cares so much about engineering speed. What did Claude Code change for them?**

According to William Bondurant, CTO of RAINN (the Rape, Abuse & Incest National Network), a messaging integration like Signal used to be months of engineering work. With Claude Code, he said, RAINN's small team can stand one up in a fraction of the time. He gave Anthropic two reasons this matters. The faster a channel gets built, the sooner survivors have one more safe way to reach a support specialist. There is also a funding effect: when RAINN doesn't have to spend on building a channel by hand, that money can go to its victim services.